The road trip planner example for Claude Managed Agents is a runnable app rather than a notebook, and that format is the reason Anthropic moved it. Runnable apps belong in the anthropics/claude-quickstarts repository, so the planner went there, to `managed-agents/roadtrip-planner`. The anthropics/claude-cookbooks repository, where the planner lived before, keeps the notebook demos, among them `CMA_coordinate_specialist_team.ipynb` and `CMA_watch_subagents_live.ipynb`.